**Which version ID do I use to pull a plugin's zip for review?**

*I want to read through a Claude Enterprise plugin's files. I only know the plugin, not any version.*

The Plugins API download endpoint is `GET /v1/organizations/plugins/{plugin_id}/versions/{version}/content`. It returns the stored `.zip` archive with `Content-Type: application/zip`, and it accepts only a real version ID. The literal `latest` is not allowed there.

You can get an ID in three ways. Read the plugin's `served_version_id` for the version members are served, read its `latest_version_id` for the newest version, or call `GET /v1/organizations/plugins/{plugin_id}/versions/latest` and take the `id` it returns. Then request `/content` with that ID.

The download requires an Enterprise Admin API key with the `read:plugins` scope, in a Claude Enterprise organization.